The `anthropic-user-profile-id` header, which carries an end customer's user profile ID, is sent the same way on Claude API token counting, Message Batches and OpenAI SDK compatibility requests. On `/v1/chat/completions`, the API ignores `user_profile_id` in the request body, so the header is what to use there too. For a Message Batch, the header applies to every request inside it, which means each batch should contain only one end customer's requests.